Two founders compare notes over lunch. One builds software that reviews contracts for lawyers, and the other builds a tool that writes code. They have heard that Anthropic now lets builders pass a no-retention arrangement on to customers, and each wonders whether it was meant for a product like theirs.

Both kinds of product appear among Anthropic's own examples. In its December 17, 2026 announcement, Anthropic said companies can offer zero data retention (ZDR) with Enterprise Frontier Safeguards (EFS) to customers in the products they build on the Claude Platform, "whether that's a coding agent, an analytics tool, a contract review tool for legal teams, or a research tool for financial teams." EFS ZDR combines zero data retention with automated safety monitoring for misuse. It launched in public beta, and offering it requires that both the building company and its customers be eligible.